Suppose a prompt counts as 10,000 tokens on a model that predates Claude Opus 4.7. Expect something near 13,000 on Claude Mythos 5.2, roughly 30 percent more, though the content decides the precise gap. Whatever the figure turns out to be, it is identical on Claude Mythos 5.1, Claude Mythos 5, Claude Fable 5.2, Claude Fable 5.1 and Claude Fable 5. The cause is a shared tokenizer: all six models adopted the one that arrived with Claude Opus 4.7.